**Claude Tag Slack workspaces in the Claude API: the three operations**

The beta organization endpoints of the Claude API include a group for the Slack workspaces used with Claude Tag. The group sits under the path `/v1/organizations/claude_tag/slack_workspaces` and has three operations: one for listing workspaces, one for reading a single workspace, and one for changing a workspace's settings.

```
GET  /v1/organizations/claude_tag/slack_workspaces        List Slack Workspaces
GET  /v1/organizations/claude_tag/slack_workspaces/{id}   Get Slack Workspace
POST /v1/organizations/claude_tag/slack_workspaces/{id}   Update Slack Workspace
```

List Slack Workspaces is a GET on the collection path. It returns the Slack workspaces that the organization owns and that have been set up. The order follows `created_at`, with the newest workspace first.

Get Slack Workspace adds `{id}` to the path and returns one workspace together with its settings. The `settings` field shows, by default, only the values that the workspace itself stores. A null in that default view has a specific meaning: the setting is not set on the workspace, and the workspace inherits it.

Update Slack Workspace uses the same `{id}` path with POST and changes those stored settings. The update is partial, so a request needs to carry only the settings that should change, and any setting that it omits stays as it was. Null has a matching meaning on the write side: sending a setting as null clears it, and the workspace then inherits that setting. When any one value in the request is refused, none of the settings in that request is stored.